`EDGAR_IDENTITY` is a setting of The Research Desk workshop app, whose Claude Managed Agents read SEC filings with `edgartools`. It holds the contact string that the SEC requires on automated requests, and it is not a secret. The value is set in `.env.local` alongside `ANTHROPIC_API_KEY`, and it is baked into the agents' instructions at provision time.